# Worked example: finding a minimum version of the Anthropic TypeScript SDK

A team maintains a research tool built on an old release of the Anthropic TypeScript SDK (anthropic-sdk-typescript). They list the features they want and look up the version that added each one.

| Requirement | Added in | Date |
|---|---|---|
| Image inputs for messages | 0.15.0 | 2024-03-04 |
| Prompt caching (as a beta) and client streaming helpers | 0.26.0 | 2024-08-14 |
| Browser usage | 0.27.0 | 2024-08-21 |
| Message batches API | 0.29.0 | 2024-10-08 |
| PDF support and message token counting | 0.31.0 | 2024-11-01 |
| Message batch delete endpoint | 0.34.0 | 2024-12-20 |
| Citations | 0.36.0 | 2025-01-23 |
| URL source blocks for images and PDFs | 0.38.0 | 2025-02-27 |

**Step 1.** The highest version in the table sets the floor. Here it is 0.38.0, because the team wants to supply images and PDFs by URL.

**Step 2.** They check whether thinking raises the floor. Version 0.37.0 (2025-02-24) added claude-3.7 with support for thinking, and 0.37.0 comes before 0.38.0, so the answer does not change.

**Step 3.** A colleague asks for web search. Web search capabilities for the Claude API were added in version 0.41.0 (2025-05-07), which moves the floor to 0.41.0.

**Step 4.** They consider a smaller variant that handles only batches. The message batches API dates from 0.29.0, but the endpoint for deleting a batch arrived ten weeks later in 0.34.0. A variant that deletes batches therefore has 0.34.0 as its floor.